Workspaces can drop off a telemetry destination's list with no sign of it in the Terraform plan. The risk arises on Claude Platform on AWS, where Terraform's view is limited to workspaces in the user's account and Region. Entries outside that view may be removed by an apply that replaces the destination or that moves among the `all`, `include` and `exclude` options. The resource affected is the Anthropic Terraform provider's `anthropic_telemetry_destination`.